"The protocol needs a new message type for this," a brokerage developer writes after struggling with an integration built on the Model Context Protocol (MCP). He plans to bring the idea to the finance-focused community group and expects it to start drafting a change.

The MCP Financial Services Interest Group (FSIG) works in a different order by default. Its first step is to identify how existing MCP primitives, the building blocks already in the protocol, and publicly shareable industry patterns address the problem. Only what remains unresolved after that step counts as a protocol gap, and FSIG brings that gap to the appropriate Working Group (WG), the group responsible for the relevant technical scope. The developer should therefore present the underlying problem and what he has tried, so the group can check existing approaches before anything is referred to a WG.